Marking an end customer (one of your own customers) as eligible for zero data retention (ZDR) on their Claude API user profile is a statement to Anthropic. It says that you established their eligibility as your terms require. If your terms require records, the mark also says that you hold them, and Anthropic might audit those records.